**Organization plugins that stopped loading**

Plugins that stopped loading in a third-party Claude Desktop deployment after v4.23118.0, released 2026-11-05, may have been installed through `organizationPluginsUrl`. That release dropped the key as a breaking change, and leaving it in the configuration did not bring the plugins back. The replacement route for the plugins still wanted was `allowedPluginMarketplaces`.